Two similarly named files, one for each sister company, sit in a shared folder at a ferry-timetable provider, and a developer hands the wrong one to the Access Transparency verifier. Each is a saved checkpoint, a signed summary of an organization's transparency log on Claude Platform (beta). Anthropic's `axt-verify` checks such files instead of accepting them as given.

A file passed with `--from` must have a signature that verifies under the ECDSA key built into the installed release. A file passed with either `--from` or `--from-trusted` must carry your own origin, the string `axt.anthropic.com/<your organization UUID>` derived from `--org`. Failing either check gives exit status `1`, and the sister company's file fails on origin.

Because the `--from` signature check uses the release's built-in key, a checkpoint archive signed before a key rotation is a separate case, covered by Anthropic's guidance on keeping your own checkpoint archive.